Five engineers shipping production code 4+ times a day, with a major architectural release about every three weeks since launch: Anthropic's case study reports this pace for a startup that did all of its internal development with Claude Code. The startup is Tasklet, maker of a cloud product in which agents built on Claude reason through tasks that users describe.